Phase 4 (Install) of the `oncall-setup` skill in Anthropic's oncall-kit repository proves channel connectivity with a test run from the Slack channel itself. The human asks:

```
@Claude what can you access from this channel?
```

Claude is then asked to read `ONCALL.md`, the team's policy file, back. If it can't read the repo, setup stops, because pasting routines against a repo the channel can't reach fails silently. Once the test passes, the "channel connectivity: unverified" gap in `STACK.md` is cleared.